**What happens when a flag is left out: defaults in MCP tunnels `setup`**

Omitting a flag from the `setup` binary is itself a choice, and the result differs by flag. This table covers four flags of the setup component for MCP tunnels on Claude Platform (research preview).

| Omitted flag | Subcommand | Result |
| --- | --- | --- |
| `--tunnel-id` | `init` | No default. Unless `TUNNEL_ID` is set, a new tunnel is created, or a stored ID is reused. |
| `--cert-duration` | `init`, `renew-cert` | The server certificate lasts `2160h`, which is 90 days. |
| `--renew-before` | `renew-cert` | `0`, so every run renews. |
| `--output` | `init`, `renew-cert` | `k8s-secret:mcp-tunnel` in a Kubernetes pod; required elsewhere. |

The first row depends on history. On a first run with no `tnl_...` ID, `init` makes a tunnel. On a later run it picks up the tunnel ID already saved in the output destination, so repeating the command does not add a second tunnel.

The third row surprises people who expect renewal to wait for expiry. It waits only if told to: supply a duration, and `renew-cert` skips the work when the existing certificate has more than that time remaining.

The last row depends on location. The component auto-detects a Kubernetes pod and falls back to the secret named `mcp-tunnel` there. Outside a pod, pass `dir:/path` for a directory or `k8s-secret:NAME` for a Kubernetes secret. Helm installs do not lean on the fallback, since the chart passes `k8s-secret:<release>` explicitly.